**Q: I'm training for a race and track everything on my watch. Can Claude on Android see my workouts and heart data, or just step counts?**

It can read much more than steps. With your permission, Claude for Android reads these from Health Connect, Android's central store for fitness data:

- **Activity metrics:** steps, distance, floors climbed, active calories and exercise duration
- **Workouts:** type (running, cycling, strength training and so on), duration, distance, heart rate data and calories burned
- **Vitals:** heart rate, resting heart rate, heart rate variability (HRV), blood pressure, respiratory rate and blood oxygen

These health features are in beta on Pro, Max and Ultra plans only, require Android 14 or later, and are limited to US users. Claude is not a medical device and can't give medical guidance, so always consult a licensed professional.